# Troubleshooting: an MCP tool call does not match the discovered tool

**Applies to:** Model Context Protocol (MCP) clients on protocol version `2026-07-28` that discover tools with `tools/list` and execute them with `tools/call`.

**Situation:** A client intends to run a server's weather tool, and it builds a `tools/call` request whose `params` include these values.

```json
{
  "name": "weather",
  "arguments": { "units": "imperial" }
}
```

**Check 1: the tool name.** Compare `name` with the `tools/list` response. The server lists this tool as `weather_current`, and the request must match that name exactly, because the server relies on it to identify what to execute. A tool's `name` is its unique identifier within the server's namespace and the primary key for execution, so the shortened `weather` is wrong.

**Check 2: the arguments.** The `arguments` object must hold the input parameters that the tool's `inputSchema` defines. That field is a JSON Schema that enables type validation and states which parameters are required.

```json
{
  "type": "object",
  "properties": {
    "location": {
      "type": "string",
      "description": "City name, address, or coordinates (latitude,longitude)"
    },
    "units": {
      "type": "string",
      "enum": ["metric", "imperial", "kelvin"],
      "description": "Temperature units to use in response",
      "default": "metric"
    }
  },
  "required": ["location"]
}
```

The request omitted `location`, the only required parameter. The optional `units` value is valid, since `"imperial"` is in the `enum`.

**Fix:** Send these values in `params`, together with the standard `_meta` fields that accompany every MCP request.

```json
{
  "name": "weather_current",
  "arguments": { "location": "San Francisco", "units": "imperial" }
}
```

**For server authors:** Tool names should follow a clear pattern. A name like `calculator_arithmetic` is preferred over a plain `calculate`.